**Q: We can't agree yet on whether git or our ticketing tool is authoritative. A colleague says cross-referencing the two is an acceptable start. True?**

Your colleague is right. Anthropic's AI-native SDLC playbook (August 2026) calls this "linkage" and sets it as the minimum bar for running markdown artifacts alongside a legacy tracking system. The references go both ways: all artifacts note the record ID, and all legacy records contain the commit SHA of the markdown file.

The playbook describes linkage as a good place to start when transitioning to the AI-native software development lifecycle, with one caveat: you are accepting that there are two sources of truth. The two systems can coexist as long as they are linked or one is declared authoritative.